A newly promoted controller, Adaeze, asks whether an agent that reconciles accounts could also book the correcting entries overnight and spare her team the morning review.

For the agents in Claude for Financial Services (the GitHub repository anthropics/financial-services), the README's answer is no. It states that nothing in the repository constitutes investment, legal, tax or accounting advice. The agents draft analyst work product, such as models, memos, research notes and reconciliations, for review by a qualified professional. According to the README, they do not make investment recommendations, execute transactions, bind risk, post to a ledger or approve onboarding, and "every output is staged for human sign-off."

Adaeze's team therefore keeps its review and does its own posting. The README also says users are responsible for verifying outputs and for compliance with the laws and regulations that apply to their firm.